**Array and scalar forms of `fallbacks`, and the betas each accepts**

The Claude API's server-side `fallbacks` parameter, which retries a refused request on another model, comes in two shapes. An array of models is accepted under `server-side-fallback-2026-06-01` or `server-side-fallback-2026-07-01`. The scalar `fallbacks: "default"` is accepted only under `server-side-fallback-2026-07-01`. A `server-side-fallback-*` value other than these two produces a 400 error. This Python SDK call pairs the array with the June beta:

```python
response = client.beta.messages.create(
    model="claude-fable-5-2",
    max_tokens=16000,
    betas=["server-side-fallback-2026-06-01"],
    fallbacks=[{"model": "claude-opus-4-8"}],
    messages=[{"role": "user", "content": "..."}],
)
```